The head of a logistics department has been told to introduce a new AI tool to his staff. His planners and their team leads already have access and understand roughly what it is, yet they keep asking what they should actually do with it. He wonders whether one training session could suit all of them, himself included. Anthropic's on-demand webinar "Claude Cowork in an Hour: Where do I start?" names this audience: anyone who has access to Claude Cowork and isn't yet sure what to do with it. Anthropic lists individual contributors, team leads and people rolling Claude Cowork out to their department, which covers the planners, the leads and the department head. The test it offers is a stage of understanding: the hour is meant for people who are past "what is this" and stuck on "what now."